An agent investigating an incident, a latency spike or elevated error rates needs a triage procedure, and so does one asked "what caused X" about a production service. Anthropic's "Ship Your First Managed Agent" workshop (in the anthropics/cwc-workshops repository on GitHub) supplies that procedure as a skill written as the SRE team's runbook for latency and error-rate incidents. The services it covers belong to a fictional e-commerce stack whose metrics, logs and deploys come from mock data. The skill is named `incident-triage-runbook`, and those four situations are the triggers listed in its description.